Four to six poetic paragraphs, free of repeated points and saved as a .md file: that is the required shape of the design philosophy Claude writes before making an artwork. The text must not mention what the art is intended for, and it should read as generic enough to be used anywhere. These requirements come from canvas-design, Anthropic's skill for posters and other static art in the anthropics/skills repository.